**Q: We're moving a JSON pipeline from Claude Haiku 4.5 to Claude Sonnet 5.5. Which prompting tricks survive, and does any of them guarantee my schema?**

XML tags around the JSON and stop sequences carry over, since both techniques from the Claude Cookbook recipe "Prompting Claude for JSON mode" (March 3, 2024) work on every model. Prefill, meaning a request that ends with an assistant message, does not: Claude Sonnet 5.5 returns a 400 for it, as do Claude Opus 5.5, Claude Fable 5.1 and Claude Haiku 5.5.

For a schema guarantee, switch to structured outputs, which current Claude models support through `output_config.format` with a JSON schema. The prompting techniques remain useful when you want free-form reasoning around the JSON or are working with prompts alone.